# Worked example: a beta message batch from token count to results

A Go service uses the beta methods of Anthropic's Go SDK (anthropic-sdk-go) to run a message batch. The params variables below are assumed to be filled in already, and error handling is omitted.

The service first counts the tokens of a sample request. `countParams` is an `anthropic.BetaMessageCountTokensParams`, the request goes to POST /v1/messages/count_tokens, and `count` is a `*anthropic.BetaMessageTokensCount`.

```go
count, err := client.Beta.Messages.CountTokens(ctx, countParams)
```

Next it creates the batch with an `anthropic.BetaMessageBatchNewParams` (POST /v1/messages/batches) and later fetches it by ID with an `anthropic.BetaMessageBatchGetParams` (GET /v1/messages/batches/{message_batch_id}). One variable can hold both results, because each call returns `*anthropic.BetaMessageBatch`.

```go
batch, err := client.Beta.Messages.Batches.New(ctx, newParams)
batch, err = client.Beta.Messages.Batches.Get(ctx, messageBatchID, getQuery)
```

Reading the output looks different. `ResultsStreaming` calls GET /v1/messages/batches/{message_batch_id}/results with an `anthropic.BetaMessageBatchResultsParams`, and its only return value is a `*jsonl.Stream[anthropic.BetaMessageBatchIndividualResponse]`. The assignment has no `err`, which sets it apart from every other beta batch method.

```go
stream := client.Beta.Messages.Batches.ResultsStreaming(ctx, messageBatchID, resultsQuery)
```

If an operator wants to cancel the batch, the service calls `Cancel`, which posts to /v1/messages/batches/{message_batch_id}/cancel with an `anthropic.BetaMessageBatchCancelParams` and returns `*anthropic.BetaMessageBatch`. Deleting is a separate call: `Delete` takes an `anthropic.BetaMessageBatchDeleteParams`, sends DELETE /v1/messages/batches/{message_batch_id}, and returns `*anthropic.BetaDeletedMessageBatch`.

```go
canceled, err := client.Beta.Messages.Batches.Cancel(ctx, messageBatchID, cancelBody)
deleted, err := client.Beta.Messages.Batches.Delete(ctx, messageBatchID, deleteBody)
```